**Are thinking blocks portable between accounts? A partner team with a separate account wants to continue our transcripts, which mix Claude Sonnet 5 and Claude Sonnet 5.5 turns.**

Partly. A `thinking` block produced by Claude Sonnet 5.5 stays with the account that produced it, or with one linked to that account. If your partner's account isn't linked, each Claude Sonnet 5.5 block that they send is dropped before the model sees it. Their request still succeeds, so the conversation continues without that reasoning. Blocks from earlier models, such as your Claude Sonnet 5 turns, are not affected by this account rule. On the Claude API and Google Cloud Vertex AI the drop is reported with the preserved-thinking beta header and is silent without it.